After creating an agent and then a session for it, a developer has two identifiers to keep, and the first characters show which is which. The one to paste into a program that streams session events starts with `sesn_`, since it names the session. The one that identifies the agent starts with `agent_`. Both prefixes belong to Claude Managed Agents, currently a beta under the header `managed-agents-2026-04-01`.